Halfway through the setup screens that follow Anthropic's approval, an admin at a ski resort operator notices a gap. The Claude organization behind the lift-maintenance log assistant is never offered for linking, and no message explains its absence.

The screens are the setup prompts for Enterprise Frontier Safeguards (EFS, in beta) in the Verification Portal on Claude Platform. They ask two things about each organization: how it is used, meaning internal use or customer use, and whether it processes PHI (protected health information). The use question should be answered by real use.

When the prompts don't offer to link an organization that the company needs and don't say why, the step to take is to contact support at https://support.claude.com/en/articles/9015913-how-to-get-support. The gap matters because an organization can't use EFS until it is linked to the company in the portal.